# Phrasebook: saying "additionalProperties is false" in four Claude SDKs

Structured outputs make Claude's response follow a JSON schema sent with the request. When that schema is raw JSON rather than a type from your language, every object in it needs `additionalProperties` set to `false`. Each SDK spells that rule differently because each keeps the schema in a different container.

**TypeScript** uses a plain object literal. The literal goes to `jsonSchemaOutputFormat()`, and the return value becomes `output_config.format`.

```typescript
additionalProperties: false
```

**Go** uses a `map[string]any`, assigned to `Schema` on `anthropic.JSONOutputFormatParam`, which sits inside `anthropic.OutputConfigParam`.

```go
"additionalProperties": false,
```

**C#** uses a `Dictionary<string, JsonElement>` on `JsonOutputFormat`, inside `OutputConfig`. The example pattern passes every value through `JsonSerializer.SerializeToElement(...)` from `System.Text.Json`, including a bare boolean.

```csharp
["additionalProperties"] = JsonSerializer.SerializeToElement(false),
```

The other C# entries get the same treatment: the string `"object"` for `["type"]`, an anonymous object for `["properties"]`, and a string array for `["required"]`.

**Java** uses a `JsonOutputFormat.Schema`, which ends up in a `JsonOutputFormat` inside `OutputConfig`.

```java
.putAdditionalProperty("additionalProperties", JsonValue.from(false))
```

The Java line contains two similar names. `putAdditionalProperty()` is a method on `JsonOutputFormat.Schema.builder()` that adds any schema keyword, so it also sets `type`, `properties` and `required`, each wrapped in `JsonValue.from(...)`. The string `"additionalProperties"` is the JSON Schema keyword, and it is added like any other.

A flat extraction schema in any of these languages carries the same four top-level keywords: `type`, `properties`, `required` and `additionalProperties`. The destination is also constant, namely the format field of the output config.